**Whose digest ends in `1444f94b`?**

While comparing a Docker Compose deployment of a Claude Enterprise MCP tunnel with published releases, you could find `sha256:c2c8d7e0b49f5cd892d76e9912d87a7c543d929425637d7d2fa7a57d1444f94b` among the image digests in the `.env` file. That value was published on December 15, 2026 as part of release 3.0.0. It identified the tunnel client image rather than the proxy: `tunnel-client`, version `v0.4.9`.